An engineer building an IDE ships a Claude Code plugin inside the editor's install folder. The folder's path changes with each editor update, so her installer rewrites users' plugin configuration every time and asks them to restart.

A plugin marketplace `command` source fits this case. Claude Code 2.1.229 (August 12, 2026) added this source type: a local command, such as an IDE, prints the plugin directory. Claude Code re-resolves the directory each session and applies it without a restart. She has her editor print the current plugin path and registers that command as the marketplace source. To have Claude Code use the printed directory in place, she sets:

```
mode: "link"
```